**Q: Our proxy strips `User-Agent`, so Anthropic can't tell that our calls come from self-hosted Claude Managed Agents, correct?**

Incorrect. Model calls can also carry the label `cma-server` in the request body:

```json
{"metadata": {"user_id": "cma-server"}}
```

Where a call reaches Anthropic, Anthropic can use this label to count usage of self-hosted Managed Agents, even if a proxy removed the `User-Agent` header. Despite the field name `metadata.user_id`, the label is the same on every server, so it doesn't identify your deployment, your users, or your sessions.

Whether the field is sent depends on the call's destination. Where the server sends it, you can set `inference.metadata.user_id` to send an identifier that you choose instead of the label.